A high school biology teacher, Mr. Delacroix, wanted to show how hemoglobin is built but had no file of the protein to start from.

With Claude Science added to Claude, he can request the file in plain language. He types: "Get the structure of human hemoglobin as a PDB file." In a chat open on a computer, he selects the file in Claude's answer to explore it in an interactive viewer beside the conversation. The same approach covers more than proteins. Claude Science viewers also handle molecules, sequence alignments and genome data, and the way in is to ask Claude for the matching file, whether that is a structure, a molecule, an alignment or a genome file.